**Q: I've done plenty of deals, and "open questions" lists are often fluff. What does the S&P Global tear-sheet skill count as a good one in its Corp Dev profile?**

The Corporate Development (Corp Dev) template in the S&P Global plugin (anthropics/financial-services repository) wants concrete, actionable diligence items, meaning things a corp dev team would need to check before making a bid. They go in the open-questions bullet of Integration Considerations. Its good examples are regulatory approval timeline and jurisdictions, change-of-control provisions in key contracts, key-person retention risk (especially founders/CTOs), customer contract transferability, IP ownership structure and outstanding litigation. Open-ended strategic questions are ruled out for this bullet.